`com.anthropic.models.beta.messages.MessageCreateParams` is the request type for the beta endpoint, `client.beta().messages()`, in the Claude API Java SDK. Its simple name has no `Beta` prefix, unlike its neighbors `BetaMessage`, `BetaStopReason` and the `BetaTool*` classes. A non-beta class in `com.anthropic.models.messages` bears the identical name, which leaves the package as the only distinguishing mark.

```java
import com.anthropic.models.beta.messages.MessageCreateParams; // beta, no prefix
import com.anthropic.models.beta.messages.BetaMessage;
import com.anthropic.models.beta.messages.BetaStopReason;
```